Aliased provider blocks give the Anthropic Terraform provider more than one Claude API identity in a single configuration. Each extra identity gets a block of its own, and it may belong to a different organization from the default block. The block below authenticates with the profile created by `ant auth login --profile research` and uses no other credential:

```hcl
provider "anthropic" {
  alias           = "research"
  organization_id = var.research_organization_id
  profile         = "research"
}
```